When Claude Code 2.1.333 stops at launch over a tool list spread across several values, the remedy is to write that list as a single value. Three tools, for example, become one quoted, comma-separated string:

```
--allowedTools "Read,Edit,Write"
```

That release began stopping the launch for some lists passed as multiple values. The two flags affected are `--tools` and `--allowedTools`.